**I raised the user's limit via the API. Why is their request still pending?**

*Called `POST /v1/organizations/spend_limits` on our Claude Enterprise org, the new limit took, but the queue entry didn't move.*

Setting a spend limit directly does not transition a pending spend limit increase request. To resolve the request in the Claude Enterprise Spend Limits API, call the approve endpoint:

```text
POST /v1/organizations/spend_limit_increase_requests/{id}/approve
```

Approving writes the same per-user spend limit row that `POST /v1/organizations/spend_limits` writes, so you don't need a separate call to set the limit when responding to a request. Both are `POST` endpoints and need an Enterprise Admin API key with the `write:spend_limits` scope.